**`.text` on the `:text` content block in Ruby**

`.text` returns the JSON string that Claude wrote for a structured outputs request made with a raw schema in the Claude Ruby SDK. It is read from the block in `response.content` whose `type` equals the symbol `:text`. Handing the string to `JSON.parse` produces a hash with string keys, such as `"plan_interest"`, and this holds even when the schema itself was declared with symbol keys.

```ruby
text = response.content.find { it.type == :text }.text
contact = JSON.parse(text)
p contact
# {"name" => "John Smith", "email" => "john@example.com", "plan_interest" => "Enterprise", "demo_requested" => true}
```